**Q: Hi! I'm new to this. Our team wants an MCP tunnel for Claude Enterprise, but we don't run Kubernetes, just a Linux server. Are we stuck?**

Not at all, because MCP tunnels in Claude Enterprise have two setup paths:

- **Helm** deploys the tunnel on Kubernetes.
- **Docker Compose** deploys the tunnel on a Linux host.

With a Linux server and no cluster, Docker Compose is the path that fits your team. A team that already operates Kubernetes would pick Helm. Whichever you choose, the setup includes testing a tool call, so plan to carry it through that test.

The choice also affects later maintenance. During an upgrade, Docker Compose commands run in the install's deployment directory, while Helm commands use `values.yaml` and the name `mcp-tunnel` unless the install has another name.